**Lecture notes: three allowlist gaps and the moment each one shows**

An omission in the Model Context Protocol (MCP) settings of self-hosted Claude Managed Agents can surface immediately, after the agent is saved, or much later. MCP servers supply agents with tools for other systems, and the self-hosted server contacts only hosts on its allowlist, `mcp.allowed_hostnames`. That list is empty on a new install, so nothing is reachable until a host is added and the change is applied. Matching is exact: `example.com` does not cover `mcp.example.com`. New entries belong in the settings file's existing `mcp` section if it has one.

*Moment one: saving the agent.* A host missing from the allowlist makes the save fail with status `400` and the message `MCP server URL host "{host}" is not allowed`. Add the exact hostname, including the port when the host runs other services, apply the change, and save again.

*Moment two: looking for the tools.* The save can succeed while the MCP tools are missing. One cause is an allowed name that resolves only to private addresses, because by default the server reaches allowed hostnames at public addresses only. When the name resolves into `10.0.0.0/8`, `172.16.0.0/12`, or `192.168.0.0/16` and you control its DNS records, also list it in `mcp.private_hostnames`, with no port, and apply the change.

*Moment three: token expiry.* For an MCP server protected by OAuth, the self-hosted server refreshes the access token at the token endpoint. Unless that endpoint's exact hostname is in `mcp.allowed_hostnames`, the refresh cannot happen, and the agent loses access when the token expires.